Roughly 2.5M Unicode characters, or around 555k words, is the amount of text that fills 1M tokens on the current Claude tokenizer. Anyone who remembers a figure near 750k words is thinking of models that predate this tokenizer, which arrived with Claude Opus 4.7. A 600k-word archive illustrates the difference: it exceeds the newer estimate and sits below the older one. These approximations help in sizing input for Claude Fable 5.1, whose context window is 1M tokens.